**Three things to confirm before testing Claude for Government on one device**

Does the test account hold a seat tier, can the device reach Claude for Government, and do you have administrator rights? The seat tier matters because a member without one can sign in, yet Claude Desktop offers that member no models. Answering yes to all three questions clears the way to pilot Claude Desktop with Claude for Government on one machine.